# Questions and answers: inference credentials on a Claude Desktop SSH host

**SSH connected. Why does the session still fail?**
In a Claude Desktop SSH remote session, Claude Code runs on the host and needs an inference credential, meaning its access to the model provider, that works there.

**What does "SSH sessions can't use your model provider settings" mean?**
The card's details name one of two causes. If the credential kind is refused, switch to a kind that works on a remote host; for an Amazon Bedrock named profile, check that profile type's requirements. If the inference endpoint is on the device itself, point the app at an endpoint that the host can reach.

**Why does a user see a card about a launcher instead?**
A launcher is what an organization can have start Claude Code on the host. When `claudeCodeProcessWrapperEnabled` is on and a Linux or macOS host names no launcher, a refused credential kind is reported under a different title:

```text
Your organization's launcher isn't set up on <host>
```

The substitution applies to the refused credential kind.

**What does `No AWS config found` indicate?**
That text appears in the details of the card `Couldn't start Claude Code on <host>`. Claude Desktop looked in the host's AWS folder and saw neither a `config` file nor a `credentials` file.

**How is it fixed?**
Add the named profile on the host. If the files are already there, make them readable for the user's account. Then have the user try again. Where a launcher should start Claude Code, also check that the host names one.